A medical writer is preparing an evidence summary on one drug. She has been searching each database separately and matching names by hand, and her editor wants every statement traced to where it came from. Amass, whose Amass Connector is listed in the Claude marketplace, says that its product replaces the database-by-database approach. In its words, the connector gives Claude "a unified biomedical knowledge layer where entities are linked across sources." Entities here are things such as drugs, genes and trials, and the linking connects them across the different collections. Amass says that this enables richer retrieval, evidence synthesis and scientific reasoning, with full source attribution. The attribution speaks to the editor's request, and the cross-source links speak to the manual matching.